**Adding up to 17 on Google Cloud**

Start with Claude Haiku 5.5, add four Claude Sonnet versions (4.6, 5, 5.5, 5.6) and six Claude Opus versions (4.6, 4.7, 4.8, 5, 5.5, 5.6), then add Claude Mythos and Claude Fable at 5, 5.1, and 5.2 each. The total is 17 models that support adaptive thinking, in which no token budget is set and Claude determines the reasoning each request gets. This is the Messages API lineup for Claude Models on Google Cloud (Google managed).